**Appending every response can hide a tool's outcome**

Many tool loops add each Claude response to the history unconditionally. With async tools on the Claude API, that habit can cause trouble that no error reveals, because the request is accepted. After the delayed output is sent, Claude might call the `wait` tool instead of reporting it. The trigger is a stored turn-ending response whose `content` contained no blocks. The fix is to test for such an empty response and omit it from `messages`.